Claude Managed Agents, a beta feature, comes with built-in tools that Claude can call autonomously while a session runs. The developer decides which of them the agent gets. That choice is made in the agent configuration, through the `tools` array passed when the agent is created. This Python SDK call gives an agent the built-in toolset:

```python
agent = client.beta.agents.create(
    name="Coding Assistant",
    model="claude-opus-5-6",
    tools=[{"type": "agent_toolset_20260401"}],
)
```